Instructions known before the first turn and instructions that arrive later are handled differently for Claude on Amazon Bedrock (`bedrock-runtime`). For the first kind, a Converse API request has its top-level `system` parameter. For the second kind, such as a new rule introduced after several exchanges, a Converse user has to switch APIs. The one to switch to is InvokeModel, on a model that supports mid-conversation system messages.